# Requeue or dead-letter? Routing failed Claude API jobs in a worker

A background worker takes jobs from a queue and calls the Claude API for each one. A failed job either returns to the queue for another attempt or moves to a dead-letter queue, a holding area for jobs that need a person.

The worker routes on the error body. Its outer `type` is always the generic `"error"`, so the useful fields are `error.type` (for example `invalid_request_error`), `error.message` (for example `max_tokens: Field required`) and the top-level `request_id` (for example `req_011CSHoEeqs5C35K2UUqR7Fy`).

```python
def route(body: dict, spend_cap_hit: bool) -> str:
    kind = body["error"]["type"]
    if kind in ("api_error", "overloaded_error"):
        return "requeue"
    if kind == "rate_limit_error" and not spend_cap_hit:
        return "requeue"
    return "dead-letter"
```

`spend_cap_hit` is the application's own flag and is not an API field.

**Requeued.** An `api_error` (HTTP 500) signals a service issue on Anthropic's side, and an `overloaded_error` (HTTP 529) signals that the API is overloaded for the moment. Both are retryable.

**Conditional.** A `rate_limit_error` (HTTP 429) has two possible causes. Sending too many requests is retryable, while hitting a monthly spend cap is not. The type is the same in both cases, which is why the function needs a second argument.

**Dead-lettered.** Among the Claude API's listed 4xx errors, 429 is the only one that can be retried. These six cannot: 400 `invalid_request_error`, 401 `authentication_error`, 402 `billing_error`, 403 `permission_error`, 404 `not_found_error` and 413 `request_too_large`.

Each dead-lettered job is stored with `error.message` and `request_id`, so the person who picks it up can see what the API reported and for which call.